Before cleaning up old machine accounts, an operations analyst named Shirin needs to know which account a particular access rule issues tokens for, so that she does not remove one still in use.

The answer is in the rule's `target` object. A Claude API federation rule binds an external OIDC identity to Anthropic and mints an OAuth access token for its resolved target. Shirin fetches the rule with the Get Federation Rule endpoint, `GET /v1/organizations/federation_rules/{federation_rule_id}`, using an `org:admin` OAuth access token, as Admin API keys are not accepted. In Anthropic's example response the target is a service account:

```json
{
  "target": {
    "service_account_id": "svac_01SDCCSbTxrXDpWc1phhtcfK",
    "type": "service_account",
    "service_account_name": "service_account_name"
  }
}
```

Here `type` is `"service_account"`, `service_account_id` starts with `svac_`, and `service_account_name` accompanies it. She can compare that ID with her cleanup list.